Pair `read:compliance_activities` with parent-organization coverage and a single Compliance Access Key reads Activity Feed events for a whole Claude Enterprise tenant: the parent organization and all of its linked organizations, the workload organizations beneath it. The scope grants read access to the Activity Feed of the Compliance API. An audit pipeline that does nothing but read this feed needs no other scope on its key.